A seed distributor's order-parsing service runs in an AWS VPC (virtual private cloud), and its engineer wants Claude calls to travel over a private AWS connection without touching application code.

AWS PrivateLink connects the VPC to the Claude Platform on AWS endpoint. The engineer creates an interface VPC endpoint in the workspace's AWS region, with a service name in the format `com.amazonaws.{region}.aws-external-anthropic`. For a workspace in `us-east-2`:

```text
com.amazonaws.us-east-2.aws-external-anthropic
```

Then private DNS is enabled on the interface endpoint. The base URL's hostname, `aws-external-anthropic.{region}.api.aws`, is the service's private DNS name, and with private DNS enabled it resolves to the interface endpoint inside the VPC. The SDK client and cURL requests keep the same base URL. The endpoint service name is a different string from that hostname.